An electrical contractor has agreed to link his job-tracking software and asks what happens next, and which part he has to do himself.

The Branch C sample transcript for the `smb-onboard` skill, part of Anthropic's Small Business plugin, shows the sequence with ServiceTrade as the tool. Once the owner says yes, Claude runs the `build-connector` skill. In the sample, that skill does four things in order:

1. It checks the connector directory.
2. It confirms that no native ServiceTrade connector exists.
3. It finds the tool on Zapier with work-order actions.
4. It sends the owner the link to connect it.

The remaining step belongs to the owner, who clicks the link and signs in on Zapier's page. The transcript marks the whole stretch as about 15 minutes, after which Claude reports that ServiceTrade is connected.